A figure of 200+ docsets appears in one Claude marketplace listing. Its named examples include languages such as Swift, Python, JavaScript, TypeScript, Ruby, Go, Rust, Java and C++, along with React, Node.js, Django, Ruby on Rails, PostgreSQL and Docker, followed by "and many more." Docsets are documentation sets, and the listing that claims this support belongs to the plugin for Dash, the macOS API documentation browser.